**Turns that die on a missing deferred tool or a failed setup**

Two failures gained explicit reasons in release 0.3.204 of the Claude Agent SDK for TypeScript, and both count as dead turns whose consumed commands report `cancelled` as their `command_lifecycle` state. In one, the turn-input builder throws before the turn has started, and `terminal_reason` is `turn_setup_failed`. In the other, a deferred tool is gone at resume, which used to yield an `is_error` result carrying no reason that lifecycle sweeps took for a clean completion. Its `terminal_reason` is `tool_deferred_unavailable`.